File upload and download requests sent to the Claude API from a `limited` Claude Managed Agents sandbox (beta, header `managed-agents-2026-04-01`) can fail with a 404 error. The message does not state the cause, which makes the failure easy to mistake for a missing file. To diagnose it, check which organization owns the API key used in the request. If the key belongs to another organization, move the call out of the sandbox.